**So at the end of intake, Claude for Manufacturing hands me a bulleted checklist of blank fields to chase up with the customer?**

No, it is meant to be an email. The `customer-inquiry-intake` skill in Anthropic's Claude for Manufacturing plugin tells Claude to draft the open questions as text the estimator can actually send. The questions come in the order a person would ask them, with enough context that the customer can answer without opening the file again. The skill's registers reference says a bulleted list of field names is only a to-do list for the estimator, while a short, clear note is what gets the answer back today. It gives the reason for that priority too: "Getting the answer back today is the metric this chain ships against."